# Questions about the `tabs` array in a Claude Messages API `browser_state` block

A `browser_state` block belongs in `tool_result` content sent to `POST /v1/messages`. It reports the caller's browser after a call to a browser toolset member.

**Can I list only the tabs that changed?**
No. The `tabs` array is the complete inventory of tabs open after the call. Changes are reported separately in the optional `state_changes` field, which covers tabs opened and download state changes. When there is nothing to report, omit that field, because an empty list is not allowed.

**What if no tabs are open?**
Send an empty array:

```json
{"type": "browser_state", "tabs": []}
```

**How many tabs can I report?**
The limit is 100 entries.

**Is `active` required?**
The boolean is optional on an individual entry. Across a non-empty array, however, exactly one entry must have `active: true`. Marking none is invalid, and so is marking two.

**Who assigns `tab_id`?**
The caller does. The identifier must be unique within the inventory and between 1 and 4096 characters long.

**What about a blank page?**
Its `title` and `url` may each be an empty string. Both allow up to 4096 characters.

```json
{"tab_id": "t3", "title": "", "url": "", "active": true}
```

**Can a failed call include the block?**
It cannot. The block is allowed only on a non-error result that answers a browser toolset member `tool_use`, and a single `tool_result` holds one at most. A tab opened during a failed call shows up in the `tabs` inventory of the next result.